**Q: We've had Claude Enterprise for a year but haven't tried Claude Security. Does the two-month credit window begin when we run our first scan?**

No, the two months of the Claude Security launch offer run whether or not your organization uses the product. Organizations that already had Claude Enterprise start on October 21, 2026. For them, the first month ends on November 21 at 00:00 UTC and the second ends on December 21 at 00:00 UTC, so those are your dates.

An organization that signs up for Claude Enterprise after October 21, 2026 starts on the day it signs up. In both cases the first scan has no effect on timing. Claude Security is in beta on Enterprise plans, and the offer ends December 31, 2026.